**`managedMcpServers` under an empty `managed-mcp.json`**

`managedMcpServers` is the Claude Code managed setting (v2.1.259 or later) that provides remote MCP servers to every user. Those servers still load when `managed-mcp.json` holds an empty map, `{"mcpServers": {}}`. The same goes for anything else allowed alongside the managed set, such as claude.ai connectors enabled with `allowAllClaudeAiMcps`. An administrator who wants MCP disabled entirely should leave those keys unset.